A string comparison on plugin scan results can fail silently after a change that arrived on 2026-12-14 in version 1.21.0 of the Anthropic TypeScript SDK. Hyphenated (kebab-case) values were replaced by underscored (snake_case) ones, so an old check simply stops matching and reports no error. The affected field is `content_scan.reason`, which that release also made an enum.

```text
old: credential-exposure
new: credential_exposure
```